**Q: If my permission settings in the Claude Agent SDK refuse one of Claude's tool calls, does Claude even know? I assumed the call just vanishes and the agent is stuck.**

Claude is told. When a tool call is denied, Claude receives a rejection message, so it knows the action didn't happen. From there it typically does one of two things: it attempts a different approach to the task, or it reports that it couldn't proceed.

Suppose you block `Write` through `disallowed_tools` (Python) or `disallowedTools` (TypeScript) on a task that involves creating a file. Plan for either outcome in your application, since Claude may look for another way forward or may come back explaining that it was unable to finish.